**`StdioClientTransport` in a Kotlin MCP client**

`StdioClientTransport` links a Kotlin Model Context Protocol (MCP) client to a local server process over stdio (standard input and output). Its `input` argument is the buffered `inputStream` of the process, and its `output` argument is the buffered `outputStream`. The process comes from `ProcessBuilder(command).start()`, where `command` is the list that launches the server. Passing the transport to `mcp.connect(transport)` makes the connection, with `mcp` being the MCP Kotlin SDK's `Client`.

```kotlin
val process = ProcessBuilder(command).start()

val transport = StdioClientTransport(
    input = process.inputStream.asSource().buffered(),
    output = process.outputStream.asSink().buffered(),
)

mcp.connect(transport)
```